**Q: The Virtual Agent skill in Claude's Zoom plugin only covers putting a chatbot on a website, right? I have mobile apps too.**

No, its coverage is wider than websites. The `build-zoom-virtual-agent` skill in the partner-built Zoom plugin (GitHub repository anthropics/knowledge-work-plugins) gives background reference for Zoom Virtual Agent in four areas:

- Web campaign/chat embeds.
- Android WebView wrappers.
- iOS WKWebView wrappers.
- Knowledge-base sync and custom API ingestion.

Both mobile platforms are therefore included, in the form of native wrappers around web chat: a WebView on Android and a WKWebView on iOS. The fourth area deals with knowledge-base content and is separate from the three embedding areas.